Checkmarx is an application security platform. Security teams and development teams use it to find vulnerabilities, prioritize them, and fix them before code ships. Its listing on the Claude Marketplace carries the heading "AI-native Application Security | Powered by Claude" and says the product offers Claude-powered agents built for security and engineering teams.